Before a commissioner can wipe a season's standings, a fantasy-football app wants them to log in to their Claude account again, even if they did so an hour ago. The developer's OpenID library supports forcing that, so it looks like a small change.

Signing in with Claude doesn't allow it. Its sign-in flow and ID token follow OpenID Connect Core 1.0, and its discovery document follows OpenID Connect Discovery 1.0, with two known exceptions. One is that an app can't require a new sign-in. The other is that ID tokens default to ES256 signatures, where OpenID Connect defaults to RS256. The app needs a confirmation step of its own for the wipe.

Pushed authorization requests (PAR, RFC 9126) are optional, so a library without them is usable. Signing in with Claude is a Beta Service, and its endpoints, parameters and behavior can change.